**Q: I wrote a pagination loop for the Claude activity summaries endpoint, but `next_page` is null on the very first response. Am I missing data?**

You have everything. Get Activity Summaries (`GET /v1/organizations/analytics/summaries`) uses the same `data` / `next_page` envelope as the Claude API's other analytics list endpoints, where `data` holds the results and `next_page` holds an opaque cursor for the next page. For this endpoint, the day series is currently returned in full in a single page.

As a result, `next_page` is currently always null. The optional `page` parameter accepts a cursor from a previous response's `next_page`, but there is never one to send. The endpoint serves Claude Enterprise organizations and requires an API key with the `read:analytics` scope.